**`IZoomVideoSDKDelegate`: every method is required**

`IZoomVideoSDKDelegate` is the callback interface of the Zoom Video SDK for Windows. The Zoom plugin's delegate reference, in anthropics/knowledge-work-plugins, states that all 80+ of its methods must be implemented, even if empty. It also notes that the number of callbacks grew significantly in SDK v2.4.x, which added callbacks for subsessions (breakout rooms), broadcast streaming, whiteboard, RTMS (Real-Time Media Streams) and enhanced annotation support. An unused callback still needs a definition, such as:

```cpp
void onHostAskUnmute() override {
}
```